**Q: Banks move huge sums every day, so I figured their systems must already handle real-time processing without trouble. Isn't that true?**

Often it isn't, according to Anthropic's Code Modernization Playbook. The playbook says many banks continue to rely on massive codebases that process trillions in daily transactions, yet these systems struggle to support the real-time processing that modern customers have come to expect. High volume and real-time capability are separate things in this account.

The playbook says such legacy architectures can limit a bank's ability to offer instant payments, real-time fraud detection and personalized services, all of which digital-native competitors provide as standard features.